For a record containing every post in a Slack channel, the place to look is the organization's own Slack history, which it must keep for that purpose. Claude is not sent all posts, and a session transcript cannot be counted on for the ones that never got to it. This limit applies to Claude Tag transcripts, which are available to Claude Enterprise organizations from the remote session endpoints of the Compliance API.